**`predefined_agents` with a worker ID and `self`**

The `predefined_agents` list under `subagents` is the roster of agents that a Claude Managed Agents (beta) coordinator can spawn. It can hold a worker's agent ID string beside `{"type": "self"}`, which stands for copies of the coordinator. The worker has to be created first so that its ID exists, as this Python code shows:

```python
worker = client.beta.agents.create(name="Web researcher", model="claude-haiku-5-5")

lead = client.beta.agents.create(
    name="Research lead",
    model="claude-opus-5-6",
    multiagent={"type": "multiagent_20261001",
                "subagents": {"type": "enabled", "predefined_agents": [worker.id, {"type": "self"}]},
                "workflows": {"type": "enabled"}},
)
```